Ethical AI and a safety-first design were, in one customer's view, what tipped a comparison of language models toward Claude. "Claude's ethical AI and safety-first design made it more attractive than other models," reads the quotation in Anthropic's case study of the recruiting company Braintrust. The speaker was Emma Teng, who held the role of Head of AI and Data there.